Dana runs customer operations for a travel agency. Her developer built a group of Claude agents that split up each rebooking question, and the answers are careful but arrive after the caller has given up.

The Claude Cookbook recipe "Multi-agent teams under latency pressure and budgets", published September 18, 2026, targets this problem. It is Python starter code for a team in which a lead agent spawns helper agents to work on parts of a task in parallel. Left alone, such a team optimizes for thoroughness over speed, because nothing in any agent's context says how long the person has waited or is willing to wait. The recipe adds a shared running clock, plus either a sentence saying time matters or a time budget on the clock line. It defaults to `claude-fable-5-1` and has not been fully tested on Claude Opus 5 and earlier models.